A client can be built with no options in the ecosystem tests of the Anthropic SDK for TypeScript:

```js
new Anthropic()
```

This works because each step's environment carries `ANTHROPIC_BASE_URL`, pointing at the local mock server, and `ANTHROPIC_API_KEY`, a fixed fake value accepted by that server alone and not a real credential. Project code is never to mention `ANTHROPIC_API_KEY` explicitly. Where a key must be named, for instance in a Worker binding or a bundler `define`, the identical value comes from `ECOSYSTEM_TESTS_FAKE_KEY`.